# How to add an approval gate to a signed-in browser task (Python)

Suppose Claude must renew a subscription on a vendor portal through the browser use tool (`browser_toolset_20260801`, stable on the Claude API), and the portal requires a login. Your executor, the code that runs Claude's browser calls, needs three arrangements.

**1. Limit the account.** Keep Claude isolated from sensitive data and actions so that a prompt injection (page text posing as instructions) can reach little. When signing in is unavoidable, use a dedicated low-privilege account and retain human confirmation for account-changing actions.

**2. Gate each call.** Purchasing, modifying accounts, messaging, accepting terms, and anything else consequential or requiring affirmative consent needs a person's approval. One turn may contain several calls, run in order, so the check belongs inside the loop. The helper functions below are your application's own, and this version treats a refusal as a failure.

```python
HALT = "Not executed: an earlier action in this turn failed."
failed = False
for call in tool_use_blocks:
    if failed:
        results.append(error_result(call, HALT))  # is_error: true
    elif is_consequential(call) and not human_approves(call):
        results.append(error_result(call, "Declined by the user."))
        failed = True
    else:
        result, failed = run(call)
        results.append(result)
```

**3. Report outcomes in the right shape.** An approved `left_click` returns a `text` block, for example `Clicked element ref_2.` You may add an `image` block with a screenshot taken after the click, which saves a separate `screenshot` call. If the turn includes `new_tab`, `list_tabs`, `switch_tab`, or `close_tab`, that result is exactly one `browser_state` block (browser context such as tab titles and URLs) with no image. An `image` is mandatory only for `screenshot` and `zoom`; all other members answer with text, either an acknowledgment or their output. No block type besides `text`, `image`, and `browser_state` is allowed.